**Pre-flight helper for compaction requests (Python)**

The function below turns a saved request body into the body of an on-demand compaction request for the Claude API (beta `compact-2026-09-04`). It uses plain Python dictionaries, and `sent` is the body of a request that the application has already sent in this conversation.

```python
def compaction_body(sent, streamed, effort, model_output_limit):
    body = {k: sent[k]
            for k in ("model", "system", "tools", "thinking", "messages")
            if k in sent}
    body["compaction"] = {"type": "summarize"}

    if streamed and effort == "max":
        body["max_tokens"] = model_output_limit
    elif streamed and effort == "xhigh":
        body["max_tokens"] = 64000
    else:
        body["max_tokens"] = 16000
    return body
```

**What is copied.** The summary is produced on the conversation's own model, under its `system`, `tools` and `thinking` settings, from precisely the `messages` that the earlier request contained.

**What the allow-list keeps out.** Three things cause the API to reject a compaction request: `output_config.format`, `stop_sequences`, and a `tool_choice` whose type is `any` or `tool`. Copying named keys, instead of cloning the whole body, stops them from leaking in from an ordinary turn. If other keys are added to the list later, these three must stay excluded.

**How the output is sized.** The floor for `max_tokens` is 16,000, and larger values are fine. Streamed requests need more at the highest effort levels: 64,000 for `xhigh`, and the model's output limit for `max`. The caller passes `effort` and `model_output_limit` in so that the helper can choose the size.

**What the caller still checks.** The last assistant turn in `messages` must not have a tool call whose result is outstanding, since such a request is rejected. Send the results, then compact. The caller also sets the beta header.